A developer at a logistics company wants Claude to work with an old desktop dispatch program shown on a 1280 by 800 virtual screen. His draft tool definition names the tool but says nothing about the screen, because he planned to mention its size in the prompt.

The size belongs in the definition. In the Claude API's beta Messages endpoint (POST `/v1/messages`), the computer use tool of version `computer_20241022` has four required fields: `type: "computer_20241022"`, `name: "computer"`, `display_width_px` and `display_height_px`. The last two give the display's width and height in pixels, and each has a minimum of 1, so a placeholder of 0 is out of range.

```json
{
  "type": "computer_20241022",
  "name": "computer",
  "display_width_px": 1280,
  "display_height_px": 800
}
```

The model calls the tool as `computer`, and that name appears in `tool_use` blocks.